**How the course AI Fluency for Scientists is organized**

The Claude Academy course AI Fluency for Scientists (beta) is divided into short lessons of 2 to 7 minutes, most of them hands-on exercises carried out in Claude. The lessons are grouped into six sections.

The first, *Lay the groundwork*, comes before any work is handed to an AI. It asks the scientist to plan how the collaboration will run and to decide which data they feel comfortable sharing. The second, *Give AI the context and goals it needs*, starts from the observation that an AI lacking context about a person's work tends to answer generically, and it shows how to make that context persist between sessions. The third, *Build good habits for working with AI*, covers habits that apply to any task and any AI tool.

With *Learn to work agentically*, the fourth section, the course changes the mode of working. A chat requires the user to direct each step, which means that time is saved only while the user is present. Learners therefore practice handing over a whole workflow, and they finish with a tested skill that does part of their work the way they would, plus an agent that reports on their field every week.

The fifth section is *Find the edge of Claude's evolving capabilities*. The sixth, *Set benchmarks for the progress that matters to you*, addresses a measurement problem: new models appear often, and their public scores reveal little about one scientist's own work. A personal benchmark lets that scientist judge within minutes whether a new model handles their tasks better.